**Sequence of events: from the Claude for Financial Advisors launch webinar to the security Q&A**

**1. The launch webinar.** Anthropic first held a launch webinar for Claude for Financial Advisors.

**2. Compiling the questions.** Following that event, Anthropic gathered the security and compliance questions that wealth management firms had raised most often.

**3. Scheduling a follow-up.** A second webinar was set for 9:00 AM PT on October 20, 2026, under the title "Claude for Financial Advisors: Your Cowork Security and Compliance Questions, Answered." Its intended audience was wealth management firms with advisors who want to use the product.

**4. The planned first part of the session.** Dor Fledel, who works in Product at Anthropic, was to take the compiled questions individually. Under the heading "What you'll learn," Anthropic announced four areas:

- The treatment of client data and personally identifiable information (PII) in Cowork and through connectors, with retention, model training and Anthropic's access to customer data among the points named.
- The controls that admins have over connectors and plugins, namely read versus write access, permissions and the way to revoke them.
- The options for audit, logging and supervision that were available at that time.
- The differences in protections from one plan to another, and the documentation on offer for a firm's vendor diligence review.

**5. The planned close.** Once the compiled questions were answered, Fledel was to take questions live from attendees.